Code that assumes at most one summary per request can be wrong when a Claude Messages API call uses web search or another server tool. Depending on where the token threshold is set and how much output is produced, the context might be summarized repeatedly before the request ends. The cause is that threshold compaction, in beta as `compact-2026-01-12`, re-evaluates its trigger whenever a new sampling iteration begins.